A developer building a code review assistant wants her agent to read pull requests through GitHub's MCP server, and her first instinct is to paste a token into the agent definition. Claude Managed Agents (beta) splits these concerns. The agent declares the MCP server by name and URL with no auth. The credential goes in a vault, a store of credentials for MCP server URLs, and each session attaches the vaults it needs through `vaultIDs`. In PHP SDK 1.0.0 or later:

```php
use Anthropic\Beta\Agents\BetaManagedAgentsMCPToolsetParams;
use Anthropic\Beta\Agents\BetaManagedAgentsURLMCPServerParams;

$agent = $client->beta->agents->create(
    name: 'GitHub Assistant',
    model: 'claude-opus-5-6',
    mcpServers: [
        BetaManagedAgentsURLMCPServerParams::with(
            name: 'github',
            url: 'https://api.githubcopilot.com/mcp/',
        ),
    ],
    tools: [BetaManagedAgentsMCPToolsetParams::with(mcpServerName: 'github')],
);

$session = $client->beta->sessions->create(
    agent: $agent->id,
    environmentID: $environment->id,
    asyncTools: ['type' => 'enabled'],
    vaultIDs: [$vault->id],
);
```

Here `$vault` and `$environment` were created earlier, and the vault holds the credential for the GitHub server URL.